**Does Anthropic SDK middleware work on Bedrock, Google Cloud and Foundry?**

*I thought request interceptors only worked against Anthropic's first-party API. We call the Messages API through cloud providers.*

Middleware isn't limited to the Claude API. This SDK hook, which runs your code before a request is sent and after its response is received, has the status "Available" for the Messages API, with all models, on each of these platforms:

- Claude API
- Claude Platform on AWS
- Claude Models on Google Cloud (Anthropic managed)
- Claude Models on Google Cloud (Google managed)
- Amazon Bedrock
- Amazon Bedrock (bedrock-runtime)
- Microsoft Foundry

Logging, custom retries or request annotation for Messages API calls can therefore be written as middleware on any of the seven. Managed Agents is a separate case, with beta middleware support on fewer platforms.